**Q: I've run the same old git build on my Linux box for years. Does Claude Code care about the version, or need git at all?**

Git is optional for Claude Code, but the version matters in two cases. When git is installed, `claude plugin eval` requires git 2.31 or later. Uploading a local repository to a cloud session from macOS, Linux, or WSL also needs 2.31 or later.

Check what you have:

```bash
git --version
```

If your Linux machine reports something below 2.31, update git before you run `claude plugin eval` or send a local repository to a cloud session. Because you already have git installed, both conditions apply to you.